Which model should receive the next user message once a first Claude model has refused a request and a second one has answered it? In the retry pattern that developers write in their own Claude Platform application code, the second model does. The conversation remains with the model that took over. Anthropic shows this as the closing step of its example "Retrying a refused request on another model," after detecting the refusal and resending the request.